**Can Claude Code's telemetry tell me how many tools a subagent called, how long it took, and whether it was a background run?**

All three are on the `claude_code.subagent_completed` OpenTelemetry event, logged when a subagent returns its result to the conversation that started it.

- `total_tool_uses` is the number of tool calls made over the whole run. `SubagentHandback` is left out of that count.
- `duration_ms` gives the run time in milliseconds.
- `is_async` tells you whether the subagent ran in the background.

A related attribute, `is_built_in`, shows whether the subagent is one of the built-in agent types. Note the difference in scope between two fields: `total_tool_uses` spans the entire run, whereas `total_tokens` on the same event covers only the final API request.